**Q: Which models accept the 300k-output beta on batches? Need the full list.**

On the Message Batches API, the beta header `output-300k-2026-03-24` allows up to 300k output tokens for nine models:

- **Opus:** Claude Opus 5.5, Claude Opus 5, Claude Opus 4.8, Claude Opus 4.7 and Claude Opus 4.6
- **Sonnet:** Claude Sonnet 5.5, Claude Sonnet 5 and Claude Sonnet 4.6
- **Haiku:** Claude Haiku 5.5

The header is a beta feature, and the raised limit is specific to batches. The synchronous Messages API has its own cap, which is 128K tokens for Claude Sonnet 4.6 and Claude Haiku 5.5, for example. Match your exact model version against these nine names before you design a job that depends on 300k tokens of output.